# What renewal needs in an SSH remote session

Claude Desktop renews no credential if it never passed one, which is the case when the host's launcher starts Claude Code or the engine on the host uses an AWS or Google sign-in there. Otherwise, renewal depends on the setup. An LLM gateway has to return HTTP 401 or 403 for an expired token, with renewal after a 403 requiring Claude Desktop 5.11492.5 or later. An identity provider sign-in needs a refresh token. A credential helper has to produce a new token on each rerun, with `inferenceCredentialHelperSilentRefreshEnabled` left at `true`.